Only ever appending to a conversation pays off twice on Claude Mythos 5.2: thinking blocks aren't invalidated by edits to earlier turns, and the prompt cache stays warm. This matters to applications that construct the `messages` array in their own code. When such an application migrates to Claude Mythos 5.2, it should run a test against the model ID `claude-mythos-5-2` to find where it alters the history, and resolve each entry reported as `prefix_binding_mismatch`.